The Gmail inbox traps guide in Anthropic's Small Business plugin tells mail-reading skills to query Gmail labels by display name. A skill first uses `list_labels` to confirm that the label exists and to see how many messages it holds, then searches by name. Names of more than one word take quotes. The guide's example queries are:

```
label:Leads
label:AP
label:Support
label:"Client work"
```